Out of 200 expected result rows, only 163 landed. The developer of a car-dealership lead-reply tool starts drafting a script to work out which test emails were skipped and run just those. He is in the middle of `/claude-api hillclimb`, the loop that improves a Claude-powered app against a fixed eval.

That script is unnecessary. When the round's `vN/results.jsonl` holds fewer than N×R rows (cases times reps), the fix is to launch the identical runner command again. Resume is idempotent at the level of each (case, rep) pair, meaning one case in one repetition, so the runner picks up where it stopped and works through the 37 missing pairs.

Once it exits, the disk is checked again: 200 rows in `vN/results.jsonl` and a `vN/summary.json` file present.